**Q: I've just taken over our organization's admin tooling, which is written in Go. I'd love to script connectors and our list of allowed IP addresses. Does the SDK cover either of those?**

A: Both came with version 2.20.0 of the Anthropic Go SDK (anthropic-sdk-go), released on 2026-12-09. That release added three connector resources to the Admin API: Connectors, Connector Requests and Connector Request Blocks. It also added support for the IP allowlist, with two operations: reading the list and replacing it. In addition, 2.20.0 introduced endpoints for the repositories and the plugins of a Claude Tag Bundle. Check that your tooling depends on 2.20.0 or later before you start.